The dynamic workflow, meaning the plan a Claude Managed Agents (beta) agent writes for a run, plays no part in three everyday tasks: following the run, reporting its result and reporting its cost. Following relies on session events such as `workflow_run.created` and `workflow_run.status_ended`, and the latter carries the outcome in `result.type`. Since obtaining the workflow text takes a paid turn, it is reserved for other purposes, such as improving the quality, cost or speed of a run that already happened.